An independent record label is releasing an album next month, and Tomás, who handles its promotion, has a thirty-second sound clip, a short video, a banner image and a set of photos he would like to show in sequence. He wonders whether one tool inside Claude could turn all four into advertising on Spotify.

The Spotify Ads by Markifact plugin in the Claude marketplace is built on Markifact's Spotify Ads MCP, and the listing says that MCP builds campaigns, ad sets and ads in four formats: audio, video, display and carousel. Those match Tomás's materials one for one, with the clip as an audio ad, the video as a video ad, the banner as a display ad and the photos as a carousel. The listing also says every change waits for the user's approval, so each campaign, ad set or ad would need his sign-off.